A hobbyist building a video game keeps his code in a repository that does not require signed commits. He would rather an assistant commit changes with the same everyday commands he types in his own terminal.

The Claude Code GitHub Action roadmap to `v1.0`, in Anthropic's anthropics/claude-code-action repository, planned an item for his situation: "Ability to disable commit signing". It described an option to turn off GPG signing, the cryptographic signing of commits, for environments where it is not required. With signing off, Claude would be able to use normal `git` bash commands for committing. The roadmap added a forecast: "This will likely become the default behavior once added." That wording is a likelihood rather than a promise, and it comes from a beta-stage document that was subject to change.